**Q: Am I stuck with `gateway.replicaCount` of `1` forever? I set it low to fit the limit while changing our Claude Enterprise MCP tunnel's certificate option on Helm.**

No. The low value makes room while the first and second installs run side by side and both count toward the tunnel limits. As the last step, once the first install is removed and any removed hosts are added back, you can raise the second install's `gateway.replicaCount` to the first install's value and apply the change. This step is optional and applies to Helm. All installs must still total at most three tunnel clients (pods and hosts), or one can be refused.